In programmatic tool calling on the Claude API, the model writes a single script that carries out a run of tool calls, and it is not sampled again until that script finishes. The feature fits runs where no reasoning is needed between one call and the next. It comes with a fixed overhead, so two kinds of job gain little from it: those with only a few small calls, and those in which each call depends on reading the previous result.